**`icon` on `managedMcpServers` entries (Claude Desktop)**

`icon` became an accepted value on remote and local entries of the `managedMcpServers` managed configuration key in Claude Desktop v3.1623.0 (2026-10-20). It takes a PNG or JPEG image encoded as a base64 `data:` URI, no longer than 4,096 characters. Any other non-blank value was ignored and produced a configuration warning. Releases before v3.1623.0 ignored `icon` altogether and still kept the MCP server entry.